**What an MCP client does when the authorization server changes**

If the authorization server changes, a Model Context Protocol (MCP) client MUST register again, and presenting the old client credentials to the new server is forbidden (MUST NOT). Stored credentials MUST be indexed by issuer identifier. All three rules follow from one principle that the specification revision dated 2026-07-28 clarified: credentials belong to the authorization server that issued them. The proposal number is SEP-2352.